**Q: Two gripes with Claude Code in VS Code: I'd like to change how wide the chat is, and old messages are missing when I reopen a long session. Any fixes?**

Claude Code 2.1.347 (December 14, 2026) addressed both in its VS Code extension.

For width, it added the `claudeCode.transcriptWidth` setting, with a choice of narrow, medium or wide. The setting is for the extension's new look, which also began using more of a wide tab by default.

For history, it added a "Show older messages" button. The button brings back earlier messages in compacted sessions that you reopen, and in very long sessions.